**A membership record for our service account has an `implicit` flag. What does it mean when it's true, and can I delete that membership?**

`implicit: true` marks the default-workspace membership that every service account has when no explicit membership exists. You can't delete it: implicit memberships cannot be removed, and their role is `workspace_user`.

The flag lives on the `BetaServiceAccountWorkspaceMember` object in the Claude API's beta organization methods, the same object that Add Workspace To Service Account (`POST /v1/organizations/service_accounts/{service_account_id}/workspaces`) returns. Its type is boolean or null, so test for `true` and allow for a null value. If you run a cleanup job over service account memberships, have it skip the records where `implicit` is true.